**Claude on the trading desk: four use cases**

Anthropic's guide "The AI Investment Firm" names four main use cases for Claude in front-office trading and execution. They are running trader analyses in a sandbox, investigating execution problems, answering cross-asset questions through market-data connectors, and parsing dealer runs, broker email and chat into structured quotes.

The first use case concerns the analyses that a desk runs as a matter of routine. Traders are given either Claude Code or a lightweight agent app, and the tool runs inside a sandbox. It comes with skills for the desk's standard analyses, and Claude produces the notebook and the charts.

The second applies when fills, latencies or profit and loss (P&L) look wrong. An agent gathers the evidence from logs, tick data and configuration, to which it has read-only access, and then ranks the likely causes.

Questions that span asset classes make up the third use case. A trader can put such a question to Claude in plain language. Claude pulls prices through market-data connectors, runs the calculations in code with the pricing tools, and writes up the result for the trader.

For the fourth, the guide assigns the work to smaller Claude models. These models parse dealer runs, axes, chat and broker emails into structured quotes and market color. That output feeds both research and the desk's quote history.